**Sonnet 5.5 September benchmark costs: launch pricing or current pricing?**

Current pricing for cache reads. Anthropic's Claude Sonnet 5.5 figures from the September 24, 2026, runs use $2 USD per million input tokens and $10 USD per million output tokens, the same input and output rates used for Claude Sonnet 5. A cache read, meaning input served from the prompt cache, is priced at Claude Sonnet 5.5's current rate of $0.10 USD per million tokens rather than its launch rate of $0.20 USD. Anthropic applied these rates to each run's recorded token counts. The $0.10 figure belongs to Claude Sonnet 5.5 specifically, since cache-read prices differ from one model to another.